**Why a session capped at 50 cents can show 53**

Seeing a `list_cost` of `"53"` on a paused Claude Managed Agents (beta) session whose cap was `"50"` cents does not indicate a billing mistake. The last model request started when the list-priced total was still below the cap, and the platform let it finish. Checks happen ahead of each request rather than during it, so the final total can match the cap or slightly exceed it. This is how the session budget's `max_list_cost` is enforced.